A scheduled deployment in Claude Managed Agents can stop running without anyone asking it to. If a scheduled run fails because a subagent was archived, or because the environment is archived or missing, the error counts as non-recoverable and the deployment pauses automatically. A rate limit, like any other recoverable failure, leaves it unpaused. The webhook that reports an automatic pause is `deployment.paused`, and a pause that you request yourself produces the same type.